Keeping a paginated export open until a 503 clears is the wrong approach when the Compliance API cannot yet evaluate a retention or data-handling setting on local sessions, which run on users' machines. Load plays no part here; the data and settings of the organization that ran the session decide it, and the condition can last a long time. You can recognize it by a message ending in "Try again later." that mentions `retention overrides`, followed by `for this page`, or by `for this session` on the retrieve and messages endpoints.